Opening the header of any NCCI file fetched for Anthropic's Claude for Healthcare fraud-detection skill shows a standard license notice from the American Medical Association, and the PFS and MCD datasets carry that notice too. The AMA holds the copyright on CPT codes and descriptions. No CPT content is redistributed by the skill, which only reads what a user has downloaded under their own license. Anyone using CPT in it therefore needs a valid AMA CPT license, something claims-processing payers typically already have.